Port 5199 on localhost is where the todo app appears, at http://localhost:5199, with a dashboard under the path `/verify`. The command that serves both is `bun run dev`, issued after entering the project folder and installing:

```sh
cd phase-3-verify
bun install
bun run dev          # app on http://localhost:5199, dashboard at /verify
```

These steps run phase 3 of How We Claude Code, a workshop in Anthropic's anthropics/cwc-workshops repository.